**Slow network or proxy timeouts on an older Claude Code**

A slow network or proxy can lead to `Request timed out` errors, and on Claude Code versions before v2.1.328 the fixes follow an order. Start by increasing `API_TIMEOUT_MS`. Should timeouts continue, move to v2.1.328 or later, then read the next timeout message and set whatever variable it names. For an installation where updating isn't possible, the remaining option is to set `API_FORCE_IDLE_TIMEOUT` to `0`.